The `session.updated` event in Claude Managed Agents reports the removal of a session budget, the session's hard spend cap, by carrying `budget: null`. No separate flag announces that the cap was taken off, so the null value is itself the signal. It matches the `budget: null` that the update used to remove the cap. Removal is one-way, which means a session that emitted this event can never have a budget added again.